Claude Security, in beta for Claude Enterprise accounts, offers three ways to export findings into an organization's own tracking and notification systems: the Claude Security API, the Claude Security connector, and webhooks. The API pulls findings into ticketing, vulnerability management, and reporting tools using a personal access token created in Claude Security settings. The connector brings a finding up in Claude or Claude Code. Webhooks, also created in Claude Security settings, push new-finding events in real time.